During a code review, Sofia, who administers her company's Claude Platform account, notices that one service states who pays for each request while the others say nothing. She asks whether the silent ones are charged somewhere unexpected.

They are not. In the beta Messages API (`POST /v1/messages`), `billing_policy` is an optional field declaring which organization is billed. Omitting it bills the calling organization as usual. Sending the default explicitly has the same result:

```json
"billing_policy": {"type": "billing_policy", "bill_to": "self"}
```

So both styles of service charge Sofia's organization, and nothing needs changing. Only the other value, `"bill_to": "user_profile"`, changes the payer: it bills the customer behind the user profile named in the `anthropic-user-profile-id` header.